The booking system for a chain of yoga studios uses PHP to have Claude write class descriptions. Its developer wants both a time limit and a retry count, and goes looking for constructor arguments named after them.

In the Claude API PHP SDK, `new Client()` (`Anthropic\Client`) accepts neither a `timeout:` argument nor a `maxRetries:` argument. Both settings are options inside the `requestOptions:` array. The retry count, `maxRetries`, is 2 unless it is changed:

```php
use Anthropic\Client;

$client = new Client(requestOptions: [
    'maxRetries' => 4,  // default is 2
]);
```

The time limit needs more care. A `'timeout'` key also belongs in `requestOptions:`, but the SDK doesn't enforce it, so on its own it changes nothing. A limit that works is configured on the HTTP client, such as a Guzzle client passed under the `'transporter'` option.